The right arrow shape in the pitch-deck skill's PowerPoint XML Reference (anthropics/financial-services) is a `<p:sp>` element in PowerPoint's OOXML markup. Its `<p:cNvPr>` gives the id and name. Inside `<p:spPr>`, `<a:xfrm>` holds `<a:off>` for position and `<a:ext>` for size, both in the length unit EMUs. `<a:prstGeom prst="rightArrow">` sets the geometry, `<a:solidFill>` sets the fill (`E67E22` is a placeholder), and `<a:ln>` with `<a:noFill/>` removes the outline.

```xml
<p:sp>
  <p:nvSpPr>
    <p:cNvPr id="10" name="Arrow Right"/>
    <p:cNvSpPr/>
    <p:nvPr/>
  </p:nvSpPr>
  <p:spPr>
    <a:xfrm>
      <a:off x="3000000" y="2500000"/>
      <a:ext cx="500000" cy="300000"/>
    </a:xfrm>
    <a:prstGeom prst="rightArrow">
      <a:avLst/>
    </a:prstGeom>
    <a:solidFill>
      <a:srgbClr val="E67E22"/>
    </a:solidFill>
    <a:ln>
      <a:noFill/>
    </a:ln>
  </p:spPr>
</p:sp>
```